In the trust policy of the review role, `OnlyNamedRolesMayRemove` narrows who can start a removal session on a customer-held Amazon S3 bucket for Enterprise Frontier Safeguards (EFS) on Claude Platform. It denies `sts:AssumeRole` when the source identity (the session's job label) is `anthropic-efs-review-removal`, unless the caller is `anthropic-review-broker-cases` or `anthropic-review-broker-aws` in AWS account `804820989669`.

```yaml
- Sid: OnlyNamedRolesMayRemove
  Effect: Deny
  Principal: {"AWS": "*"}
  Action: sts:AssumeRole
  Condition:
    ArnNotEquals:
      aws:PrincipalArn: ["arn:aws:iam::804820989669:role/anthropic-review-broker-cases", "arn:aws:iam::804820989669:role/anthropic-review-broker-aws"]
    StringEquals:
      sts:SourceIdentity: anthropic-efs-review-removal
```